Three separate token templates sit in the identity provider of a real-estate listing generator, each addressed to a different URL on `auth.claude.com`. A teammate proposes merging them into one token that lists all three URLs plus the app's client ID.

Neither design fits Claude Platform OAuth, a beta service whose behavior can change. The client assertion, which is the JWT from the identity provider that authenticates the app, must have exactly one audience in its `aud` claim. That audience is the **Expected audience** shown on the app's **Client authentication** tab. It isn't the client ID, and it isn't the full URL of the endpoint being called, such as `https://auth.claude.com/v1/oauth/token`.

The team copies the value from the tab into a single template. If the tab shows `https://auth.claude.com`, the claim reads:

```json
"aud": "https://auth.claude.com"
```